**Q: What per-session storage quota should I plan around for self-hosted Claude Managed Agents on Docker Compose?**

There is no quota. Session volumes, which hold each session's `/workspace` files, have no size limit on Docker Compose. They also share a disk with the database, so growing volumes can fill that disk and stop the database.

Monitor the disk and free space when it runs low. To see how large each volume is, run:

```
docker system df -v
```

When you clear space, never run `docker volume prune --all` on the Docker host. That command deletes the files of live sessions that are between turns.